**What is Slideworks in the Claude marketplace? I saw the name and couldn't tell what it does.**

Slideworks is a plugin listed in the Claude marketplace, and its purpose is making PowerPoint presentations. Its listing says that it builds "consulting-grade PowerPoint decks from Slideworks' curated library." That wording is the listing's own description, so "consulting-grade" is the listing's claim about the quality of the output. The library is Slideworks' own curated collection, and the listing says that the plugin browses its reference slides and core layouts when it builds a deck. The marketplace page for Slideworks has an "Add to Claude" button, which opens in a new tab.